Anthropic's webinar "How Anthropic secures its agents" includes a lesson titled "Earn trust in automation." It recommends three steps for new reviewers. They are piloted in shadow mode, meaning they run without their verdicts taking effect. They are red-teamed, meaning deliberately attacked to expose weaknesses. Their approvals are also sampled. The webinar was scheduled for January 20, 2027.